A running club's iPhone app asks Claude for training plans straight from the device. The coach wants paying members to get longer plans, and the developer assumed that the credential on each phone would tell Claude who is asking.

It doesn't. With App Attest, which lets genuine iOS and macOS installations call the Claude API without an API key, the access token carries no end-user identity. It identifies the app, not the runner holding the phone, so the check for a paid membership belongs in the app's own code.

The token is narrow in other ways too. It is scoped to the developer's workspace, expires after 1 hour, and allows two operations only: sending messages and counting tokens. The Claude for Foundation Models Swift package (beta, OS 27 betas required) requests a new token as the old one expires.